**Q: I never set `OTEL_LOG_TOOL_DETAILS`, yet I see third-party plugin names in my Claude Code telemetry. I thought unset and off were the same thing.**

For this variable, unset and `0` differ. `OTEL_LOG_TOOL_DETAILS` governs the logging of tool parameters and is disabled by default. While it is unset, however, third-party plugin and skill names can still appear in Claude Code's `plugin.name` and `skill.name` OpenTelemetry attributes. An explicit `0` hides those names:

```bash
export OTEL_LOG_TOOL_DETAILS=0
```

That value doesn't remove every name from your data. Some span attributes, such as `tool_name`, carry MCP server and tool names whatever the variable is set to.